# Briefing: Claude Models in Use at Carvana

**Subject:** Which Claude models Carvana used, and for what, at the time of Anthropic's customer case study.

**Company and product.** Carvana is a large online car retailer in North America. The case study centers on Claude Tag, an AI that works in Slack. When a production alert reaches a channel, Claude Tag can start investigating at once, determine which team owns the affected code, and post a root-cause analysis formatted the way that team prefers, ahead of any manual work by an engineer.

**Who evaluates models.** Carvana's internal testing group is known as the Pathfinders. Its testing of Claude models goes back to Sonnet 3.5 and covers coding and other complex, multi-step work.

**Models by use.**

- *Opus 5* was the default for Claude Tag, and Carvana found it very well-suited to the range of tasks run through Tag.
- *Opus, Sonnet, and Haiku* were all in use across the company, chosen by the needs of each workflow.
- *Fable* was available to select power users beyond engineering.

**A legal example.** One of those power users was a senior attorney at Carvana, who used Fable to work across large transaction document sets. The case study reports that consistency held even deep into lengthy reviews. The attorney particularly valued two abilities in Fable: distinguishing between facts and estimates, and identifying gaps in the material rather than filling them with plausible answers. "In my work, a confident wrong answer is far worse than no answer," the attorney said.